By default, an agent in Claude Managed Agents starts a session with no view of what it learned in earlier sessions. A developer who wants knowledge such as user preferences or project context to carry over needs somewhere durable to keep it. The public beta feature for this is the memory store, a set of small text documents that is scoped to the workspace and survives from one session to another.